A cost-only effort sweep runs a Claude API workload across the same matrix of configurations as a normal effort sweep but omits the pass-rate column. It is meant for projects that have no eval. For every task, the report places the outputs from each effort setting next to one another, which gives a person the material to judge quality directly. The report should state that it ran in this mode, and no grader should be invented to fill the missing column.